**Subagents in the background by default**

Subagents, the agents to which Claude delegates tasks in Claude Code, began running in the background by default in version 2.1.198 (July 1, 2026). With this default, Claude kept working while a subagent ran and received a notification when the subagent finished. Until that release, the behavior had been a gradual rollout.